**`user_location` on `web_search_20250305`**

`user_location` is an optional field on the web search tool `web_search_20250305` in the Claude API beta Messages endpoint (`POST /v1/messages`). Its value is a `BetaUserLocation` object or null, and it holds parameters for the user's location. Those parameters are used to provide more relevant search results. The field sits in the tool definition next to `type: "web_search_20250305"` and `name: "web_search"`.